Every line in Oluwaseun's Claude Code status screen looks right: the company proxy's address is listed and a credential is named. Before a pairing session with a teammate, he wants proof that requests really get through, and he assumes he needs a test script.

The check is simpler. The proxy is an LLM gateway, which his organization runs between Claude Code and the model provider. After reviewing the **Status** tab with `/status`, he closes the menu and sends any prompt in Claude Code, such as a question about the repository he has open. A normal response from Claude, with no error, confirms that the gateway connection works.

Correct-looking status lines are not the final word, because the message can still fail. In that case Oluwaseun would move on to troubleshooting the gateway error.